A property management company runs a maintenance-triage agent on self-hosted Claude Managed Agents. Some tickets sit untouched for weeks, and the engineer planning a rollback wonders whether the draft estimates that those quiet sessions wrote to disk will still be there afterward.

The risk comes from idle cleanup. This feature of self-hosted Claude Managed Agents deletes a session's `/workspace` files once the session has been idle for a set time. It can remove files that are still needed in two situations: when the deployment runs release 0.17.x or earlier, and after any restore of a database backup.

The engineer therefore disables it before rolling back. On Kubernetes, that means changing `dispatcher.retentionDays` to `0` in each old and new sandbox values file that sets it. On Docker Compose, it means setting `CMA_SANDBOX_WORKSPACE_KEEP=0` in both releases' `.env` files.